A security director at a midsize insurer has budget for a single new pre-release measure this quarter and must choose which.

Anthropic's "Preparing your security program for AI-accelerated offense" makes the choice explicit. Within its recommendation "Find bugs before you ship them," it says of AI vulnerability scanning: "If you implement one thing from this section, implement this." The logic is that you should scan your own code and systems with the same kind of model an attacker would use, before they do.

According to Anthropic, this can be done with a large language model today, and it requires three things: an isolated agent, a verification step to filter noise, and a path into the existing triage process. The director's plan therefore covers isolating the agent, confirming its findings, and routing them to the queue her analysts already work from.